**Q: If management quotes a run-rate synergy number, I can just drop the whole amount into the first year of the merger model, can't I?**

The merger-model skill in Anthropic's anthropics/financial-services repository advises otherwise. Its notes call synergy phase-in critical, on the grounds that Year 1 is often only 25-50% of run-rate synergies. Run-rate synergies are the full annual amount once phased in, and phase-in is the timeline for reaching that level. The skill has Claude gather the phase-in timeline together with the expected revenue and cost synergies as a deal-term input. The 25-50% range is described as what often happens, not as a fixed assumption.